The Claude Cookbook guide "Text to SQL with Claude", published September 23, 2024, assembles its natural-language-to-SQL system in stages. Setup comes first and creates a test SQLite database. A basic Text to SQL prompt follows, which the guide then improves with examples and afterwards with chain-of-thought prompting. The next stage implements RAG (Retrieval Augmented Generation) for complex database schemas. Query self-improvement comes after that, and evaluations are the last stage of the build. The model throughout is set as `claude-sonnet-5-5`.